Tax season is far off, but the team behind a receipt-sorting app is already thinking about it. Usage is light now, so paying per use is fine. Later they may want a provisioned throughput arrangement, and they hesitate to pick an endpoint until they know which billing styles each one allows.

For today, the choice is open. Claude Models on Google Cloud (Google managed) accepts pay-as-you-go traffic on all three endpoint types: global, multi-region and regional.

Provisioned throughput takes a lookup, since it has to be confirmed for the particular model and endpoint type. The team should go to Google Cloud's "Anthropic's Claude on Google Cloud models" documentation at https://docs.cloud.google.com/gemini/platform/models/partner-models/claude, open the page for the model they use, and see which endpoint types offer it. A later change of model calls for checking the new model's page as well.